An engineer on a coding-tutor app sees a long Claude API conversation rejected with a 400 `invalid_request_error`. The history has dozens of turns with Claude's reasoning in them, and she has been deleting turns one at a time to find the culprit.

That search is unnecessary. When a thinking block (Claude's returned reasoning) fails the prefix check, the message opens with the position of the first failing block:

```text
messages.{i}.content.{j}: Invalid `signature` in `thinking` block. The block is bound to a different conversation. Remove the block, or set `thinking.block_binding.prefix_mismatch_behavior` to "drop_block".
```

The `messages.{i}.content.{j}` part points to the message and to the content block inside it. It marks only the first failure. The rest of the text names both ways forward: take the block out, or set the mismatch behavior to `"drop_block"`, which needs the `thinking-binding-controls-2026-08-01` beta header.